An analyst at a wine distributor removes a scheduled task she no longer needs, and its cloud sessions go with it. The team's session tracker still lists them as open a week later, because it closes an entry only on seeing a deletion event.

The tracker watches the Compliance API Activity Feed, Claude Platform's record of activity across an organization, for `ccr_session_deleted`, the activity type that marks a session in the cloud as deleted. Some of these activities arrive late, by hours or days, after the Compliance API or a retention policy deletes the session's chat. This case is different. When a session is deleted because a user deleted a scheduled task, the feed records no `ccr_session_deleted` activity for it at all. Re-querying will not produce one, and the tracker should not treat its absence as a sign that the session is alive.